**What exactly does a streaming tool runner yield?**

*I passed `stream=True` to `client.beta.messages.tool_runner(...)` in Python and expected the `for` loop to hand me events. The objects look like something else.*

Each item is a stream, one per turn of the conversation, so you need two levels of iteration. The outer loop walks over turns, and the inner loop reads that turn's events one by one. Afterwards, `get_final_message()` on the same stream returns the accumulated message for that turn.

```python
runner = client.beta.messages.tool_runner(..., stream=True)

for stream in runner:          # one stream per turn
    for event in stream:       # events within the turn
        print(event.type)
    message = stream.get_final_message()
```

The tool runner is the beta helper in the Claude API's Python SDK that calls your tool functions between turns.